**Describing your OpenID Connect provider to Claude Desktop on 3P**

Workforce Identity sign-in to Google Cloud's Agent Platform (formerly Vertex AI) has two stages in Claude Desktop on 3P: the user authenticates at the organization's OpenID Connect provider, then the app trades the resulting ID token at GCP STS. The app needs the OAuth client ID of a desktop app registration, which is a public client using PKCE, and that goes in `clientId`, the one required attribute. Unless you supply space-separated `scopes`, the app uses `openid profile email offline_access`. These attributes live in the object `inferenceVertexWorkforceOidc`, supported since version 1.10628.0.